Priya maintains a Claude Code plugin for writing release notes. She checks it by pasting prompts into a session and reading the replies, and she wants those checks automated.

The `claude plugin eval` command (Claude Code v2.1.269 or later) runs a plugin against test cases, each a prompt plus graders. A grader is a pass/fail check, and its required `type` key takes one of six values:

* `regex`: a pattern is found in a target
* `tool_used`: a tool was called a certain number of times
* `tool_order`: one tool was called before another
* `file_exists`: Claude created a matching file
* `llm`: a judge model votes on a rubric
* `baseline`: a judge compares the run with a reference transcript

Priya writes one `.md` file per check under `graders/`. Every eval run and every judge grader is a real model call, counted against her plan's usage or API bill.